A board member is forwarded a drug landscape report and has three questions before reading it: how old is it, can she act on it as advice, and was the disease area chosen by someone or guessed? The competitive map produced by the asset-comps skill, from Anthropic's GitHub repository anthropics/life-sciences, answers all three in a line just below the title:

```markdown
**As of**: [`researched_on` from findings.json]. A research aid built from the cited sources. It isn't investment, medical or regulatory advice. [If the indication was assumed and not given, say so here.]
```

The date is the `researched_on` value in findings.json, the file holding the research findings. The map describes itself as a research aid and disclaims investment, medical and regulatory advice. When nobody specified the indication and it was assumed, that same line says so.